Polling, for a Claude Managed Agents session (beta), means reading its events through the list call instead of an open stream. The Anthropic Java SDK expresses it as an ordinary for-each loop over the auto pager that is chained to `events().list(...)`:

```java
for (var event : client.beta().sessions().events().list(session.id()).autoPager()) {
    System.out.println(event.type() + ": " + event);
}
```

The session ID is the single argument to `list`. Each pass through the loop prints one line that begins with the value of `event.type()`, followed by a colon and the event itself.